# How to tag Claude API spans with an end user ID (Anthropic Python SDK)

API spans, the spans that the Claude API produces for a request, can carry a `user.id` attribute. The value travels as baggage: key-value pairs in the request's W3C `baggage` header.

**1. Choose an opaque ID.** A value such as `4f2a` works. To protect user privacy, the API discards any `user.id` that contains an email address.

**2. Make sure that baggage gets written.** The Anthropic SDK builds its tracing headers, such as `traceparent`, with your application's OpenTelemetry propagator, the component that writes trace context into requests. Baggage goes out when that propagator writes it. An application that registers only the W3C trace context propagator sends trace context and no baggage, so register the W3C baggage propagator as well.

**3. Attach the entry around the call.**

```python
from anthropic import Anthropic
from opentelemetry import baggage, context

client = Anthropic()

token = context.attach(baggage.set_baggage("user.id", "4f2a"))
try:
    message = client.messages.create(
        model="claude-opus-5-6",
        max_tokens=1024,
        messages=[{"role": "user", "content": "Hello, Claude"}],
    )
finally:
    context.detach(token)
```

`context.attach` returns a token, and the `finally` block passes it to `context.detach` whether or not the request succeeds.

**4. Check the API spans.** When `user.id` is absent, confirm that the baggage propagator is registered and that the ID has no email address in it. Other SDK languages differ slightly: C# does not need the baggage propagator registration, and TypeScript needs a context manager registered too. One case has an organizational cause: if your organization has a HIPAA or FERPA data-handling restriction with Anthropic, the API doesn't set `user.id`.